**The "will stop in about a minute" notice in Claude Code agent view**

Agent view, the research-preview screen opened with `claude agents`, can print this notice as it exits:

```text
Background sessions still running will stop in about a minute. Run 'claude agents' to keep them.
```

The notice means that no supervisor is running. The supervisor is the background service that runs Claude Code background sessions after agent view or the terminal closes. Running `claude agents` in the shell within that minute starts a new supervisor, and the background sessions keep running.